**A deferred call vanished after resuming with a prompt (Claude Code)**

Picture a `claude -p` session in which a `PreToolUse` hook deferred a call to an MCP tool. You resume with a prompt while the MCP server is disconnected, Claude Code replies without that tool's result, and the call is gone, though you never set `CLAUDE_CODE_DROP_UNAVAILABLE_DEFERRED_TOOL`. The remedy is to wait until the tool is available and then send a fresh prompt. This automatic drop is the behavior of Claude Code releases earlier than v2.1.319.